**One door for all the traffic**

Network engineer Olu supports a company where one division uses Claude Code through Amazon Bedrock and another through Google Cloud's Agent Platform. He hoped that routing through a cloud provider would let him skip the firewall work, and he is also tired of piecing together request records from separate places.

The firewall work stays. Claude Code's proxy and firewall requirements, listed on the Network configuration page of the Claude Code docs, apply regardless of which API provider an organization uses.

For his second problem, the option to look at is an LLM gateway. It fits when an organization wants a single endpoint in front of multiple providers, or wants centralized request logging. Olu wants both, so he would meet the network requirements for each division and follow the LLM gateway page to place one endpoint in front of the two providers.